Is there a way to use the Messages API with SSE streaming while staying on Amazon Bedrock? There is, for the Claude models that Bedrock makes available on its `bedrock-mantle` endpoint. Requests go to the path `/anthropic/v1/messages` instead of through `InvokeModel` or `Converse`. The integration that works this way is called Claude in Amazon Bedrock.